"If I patch this file by hand, will my work get wiped out?" Aisha, an engineer preparing a helper for the Anthropic SDK for Python, asks this after noticing how uniform much of the code in anthropics/anthropic-sdk-python looks.

The repository's CONTRIBUTING.md explains that most of the SDK is generated code. Modifications are persisted between generations, so a manual patch is not simply erased. It may, however, result in merge conflicts between the manual patch and changes from the generator.

Two directories are exempt: the generator will never modify the contents of `src/anthropic/lib/` or `examples/`. Aisha now knows that code in those directories stays untouched by the generator, while an edit to generated code elsewhere persists but may need a conflict resolved later.